**Q: Assistive, augmentative, automated: what's the difference in Anthropic's AI impact assessment skill?**

They describe where an AI system sits in a workflow, according to how much a human is involved. The `aia-generation` skill in the `ai-governance-legal` plugin of the claude-for-legal repository defines them as follows:

- **Assistive:** a human reviews the output.
- **Augmentative:** a human can override the output but usually doesn't.
- **Automated:** there is no human in the loop.

The skill has Claude ask which of the three applies during intake (Step 2), among the questions about the system, before the assessment is written. If staff have an override that they seldom use, for example, the system fits the augmentative definition.